**Q: What format goes inside the `code` block of a Claude apps gateway policy? We already ship a `managed-settings.json` through MDM. Can I reuse it?**

Mostly, yes. Each `code` or `cli` value in a Claude apps gateway policy is a complete Claude Code `managed-settings.json` document expressed as YAML. The schema is the one you would deploy via MDM or at `/etc/claude-code/managed-settings.json`.

The Claude Code CLI applies the delivered document at the managed tier, which ranks above user and project settings, and it takes the place of server-managed settings. For that reason, the CLI ignores settings that are restricted to OS-level policy sources. `policyHelper` and `wslInheritsWindowsSettings` are two examples: if you copy them from your MDM file into the gateway policy, they are ignored.